When the API no longer accepts an `anthropic-beta` header value configured on a telemetry destination in Terraform, the fix is to correct the list of values and then run `terraform apply -refresh=false`. That list adds to whatever the Anthropic Terraform provider already sends through its provider-level `betas`, and an edit that touches nothing else is applied as an in-place update. On the `anthropic_beta_telemetry_destination` resource, the list is the optional `betas` argument.